Some people using the Claude for Manufacturing plugin cannot set an environment variable, and every Cowork user is among them. They still need somewhere to keep commercial rates. For them, `onboarding` step 10 shows the plant the values, waits for a yes, and then writes a `## Plant rates` block, stored in the user's Claude account on a private page named `Plant rates: <company>`. Only the state of each rate then appears in the profile's `### Commercial rates` section. The plugin calls this block the plant's rates file.